A school district's timetable assistant already has a tunnel, made last week by a colleague. The developer finishing the deployment wants his bootstrap run to use that one and avoid producing a duplicate.

With MCP tunnels on Claude Platform (research preview), the `--tunnel-id` flag of `setup init` names the tunnel to attach to. IDs have the form `tnl_...`, and the `TUNNEL_ID` environment variable works as well.

```bash
docker compose run --rm setup init \
  --api-url "$API_URL" \
  --output dir:/path \
  --tunnel-id tnl_...
```

Leaving the ID out makes `setup init` create a new tunnel. There is one exception: a tunnel ID already stored in the output destination is reused on re-runs. The district's developer starts with an empty destination, so he needs the flag the first time. Later runs against the same output pick up the stored ID.